SEP-2148, the MCP Contributor Ladder created on 2026-01-15, lists five ways the Model Context Protocol community recognizes its contributors. Contributor lists such as `MAINTAINERS.md` name them, and GitHub teams give them appropriate access. They receive public acknowledgment in release notes and speaking opportunities at community events. Badges on community platforms are the fifth form, with the condition "if implemented". The SEP has Final status and is a historical record of the accepted design.